**Rollout note for owners: introducing skills in a Claude organization**

Skills extend Claude with specialized knowledge and workflows, and they need code execution to be enabled. Owners who introduce them on a Team or Enterprise plan can prepare for three points.

**Know the starting state of sharing.** The Skill sharing toggle is one of the settings that make the "Share" button appear for members, and its default depends on the organization. Team plans have it on from the start, as do Enterprise plans where no skills preference has been set. The exception is an organization with HIPAA readiness or another regulated configuration. There, both skills and skill sharing begin switched off, and an admin can enable them.

**Point newcomers to Anthropic's skills.** The recommended path is to start simple. Members should first use Anthropic's pre-built skills, which cover Excel, Word, PowerPoint, and PDF work, to understand how skills function, and create custom skills afterward. With Code execution and file creation on, Claude uses the built-in skills automatically when they are relevant, so members don't need to invoke them explicitly.

**Explain what can be published.** When an owner has turned on publishing, a member can use "Publish to org" for a skill that the member created. Three kinds of skill are excluded:

- Anthropic's built-in skills
- skills that were shared with the member
- skills that the member installed from the organization's library

A member who begins with the built-in PowerPoint skill therefore can't publish it, and the same holds for a skill received from a teammate. Owners have a separate route: they can provision skills for all users through organization settings.